**I run recruiting for a small team and I'm curious how much the Workable plugin for Claude really covers. I'd assumed it was a handful of lookup tools. Is that about right?**

It is broader than that. The Workable listing on the Claude marketplace says the Workable MCP server, which links an AI assistant to Workable, has 40+ tools spanning the full hiring lifecycle. By the listing's account, a user can manage jobs, move candidates through pipeline stages, add reviews and comments, and handle requisitions and offers. Access to employee and HR data is included as well. The listing says all of this can be done without leaving the AI interface.